**Comparison: how GitLab and Midjourney described Claude**

Anthropic's announcement of the Claude Enterprise plan on September 10, 2024 featured two early customers, GitLab and Midjourney. Anthropic said that early customers like these had used Claude for Work for brainstorming, streamlining internal processes, creating and translating content, and writing code. Each company supplied a statement, and the two emphasized different things.

| | GitLab | Midjourney |
|---|---|---|
| Speaker | Taylor McCaslin | Caleb Kruse |
| Title | Product Lead for AI and ML Tech | Chief of Staff |
| How Claude is described | A tool that feels like an extension of team members' work and expertise | "an incredible virtual collaborator" |
| Main emphasis | More complex tasks, greater impact, protected IP | A range of specific uses |

McCaslin's full statement reads: "Claude offers our team members a tool that feels like an extension of their work and expertise, allowing us to take on more complex tasks and deliver greater impact while ensuring GitLab's IP remains private and protected."

Kruse listed concrete tasks instead: "We use Claude for everything from summarizing research papers, to doing Q&A with user feedback notes, to iterating on our moderation policies." Kruse added that Midjourney was excited to keep working alongside Claude as the company grew and explored new domains.